The message of a `model_request_failed_error` event won't mention inference geography even when geography is the cause. In a Claude Managed Agents session with async tools (beta, header `managed-agents-2026-04-01`), this stream event can occur because the workspace doesn't allow the session's inference geography. Check for that yourself, keeping in mind that other failed model requests have the same type. If it applies, allow the geography again and then send a message.